A graduate student in Los Angeles is budgeting for a ride to a job interview and is about to ask for the fare "from campus to downtown". Both places cover a lot of ground, and he wants a number he can rely on.

The marketplace listing for the Uber plugin for Claude addresses this directly. It tells users to "Ensure accurate pricing by providing a precise pickup and dropoff location". The plugin gives real-time Uber fare estimates between two locations in the United States, and the listing ties their accuracy to how exactly those two points are given. The student should replace "campus" with the exact place where he will be picked up and "downtown" with the exact address of the interview.